Sofia inherited her company's Slack setup for Claude and found three HubSpot keys: one on the organization, one on the sales workspace, and one on `#enterprise-deals`. Before cleaning up, she wants to know which one Claude tries first when an account executive asks a question in that channel.

In Claude Tag, the answer comes from Agent Proxy, the component that injects credentials into Claude's requests at the network boundary. Agent Proxy checks the channel's credentials and domain entries first, then the workspace's, and then the organization's. Within each of those levels it goes by priority. For a request from `#enterprise-deals`, the channel's own HubSpot key is therefore checked ahead of the sales workspace's key, and the organization's key comes last. The same order applies to domain entries.